PanOS MCP is a Claude marketplace plugin for controlling Palo Alto Networks PA-Series firewalls and Panorama with AI, and security policies are one of the areas that its listing names. The policy and profile tools shown on that page include:

```
get_security_rules
get_security_profiles
get_security_profile_groups
get_pbf_rules
get_dos_profiles
get_qos_rules
```